A long agent conversation on the Claude API can grow until it approaches the limit of the context window, or would pass it. In that situation the earlier part of the conversation can be condensed into a summary. The server does this work, and the result is a block that stands for the earlier context, known as a compaction block. The feature to reach for is compaction.